A language-exchange startup sells its conversation-feedback feature to schools that run it on different clouds. One installation calls the Claude API, one uses Claude Platform on AWS, two use Google Cloud, and one uses Amazon Bedrock. The developer needs to know how many distinct strings to ship for Claude Opus 5.6.

Two strings cover all five installations:

| Platform | Model ID |
| --- | --- |
| Claude API | `claude-opus-5-6` |
| Claude Platform on AWS | `claude-opus-5-6` |
| Claude Models on Google Cloud (Anthropic managed) | `claude-opus-5-6` |
| Claude Models on Google Cloud (Google managed) | `claude-opus-5-6` |
| Amazon Bedrock (`bedrock-runtime`) | `global.anthropic.claude-opus-5-6` |

Only the Bedrock installation differs, even though Claude Platform on AWS also has AWS in its name. The Bedrock ID applies to the `bedrock-runtime` endpoint, and its `global` prefix lets AWS route requests worldwide.